The Claude Code sandbox is a boundary applied by the operating system. When it is turned on, the operating system limits which files and which sites Claude's commands can reach. Sandboxing is available on macOS, Linux and WSL2. Organizations can enforce it through managed settings, the configuration that admins control, and the same managed settings can also enforce permissions and deny rules.